**Q: Zoom's official Team Chat chatbot repos are all Node.js, aren't they? We're a Python shop.**

They are not all Node.js. The partner-built Zoom plugin in Anthropic's knowledge-work-plugins repository lists official Zoom repositories, and its Team Chat & Chatbots group includes `chatbot-python-sample`, a Python chatbot with threading. On the Node.js side, the list has `node.js-chatbot`, a Node.js chatbot library, and `chatbot-nodejs-quickstart`, a Node.js chatbot quickstart. It also gives `node.js-chatbot-cli`, described as a chatbot CLI (command-line interface) tool. For a Python team building a Zoom Team Chat bot, the repository to open is github.com/zoom/chatbot-python-sample.